A security reviewer at a logistics firm is asked to approve an endpoint that will sit on the public internet and start compute whenever Anthropic calls it. She wants to know what stops a random request from setting off work.

The endpoint in question is `modal_sandbox_webhook.py`, the webhook app in the Modal self-hosted sandbox demo in Anthropic's claude-quickstarts repository (`managed-agents/self-hosted-sandboxes/modal`). It applies three gates before touching the queue. It accepts POST requests only, it caps the request body at 1 MiB, and it checks the signature, verifying the `session.status_run_started` webhook with `client.beta.webhooks.unwrap()`.

Only after those checks does the SDK poller drain the self-hosted environment's work queue:

```python
client.beta.environments.work.poller(drain=True, auto_stop=False)
```

The `whsec_...` secret that the Console issues when the webhook URL is registered is stored in the Modal secret as `ANTHROPIC_WEBHOOK_SECRET`.